**Assembling `messages` in a chat agent that uses async tools**

An inventory assistant in Python starts a stock reconciliation through an async tool on the Claude Messages API: the application answers the call with `status: "running"` and sends the real result later. Users keep typing in the meantime. These steps adapt the sample Python async tool loop.

**1. Store Claude's responses whole.** A response can include thinking blocks alongside `text` and `tool_use` blocks. Add the response's entire `content` to `messages`. The sample loop does this already, so don't filter it down to the blocks that the chat window displays.

**2. Don't append new user text to the last message.** The sample sends a single user message, at the start:

```python
messages: list[MessageParam] = [{"role": "user", "content": "Run the tests of the api package and tell me what failed."}]
```

Its helper `add_results`, which writes tool results into the conversation, expects the last message to contain results only, and it rebuilds that message.

**3. Hold the user's text somewhere else.** Keep it apart from the results, and make `add_results` responsible for building every `user` message.

**4. Put the results first.** Suppose Claude called the wait tool, which it uses when it has nothing to do until a result arrives. The reconciliation finishes, and the user writes "Include the north warehouse too." The `user` message is then built like this:

- the `tool_result` blocks, meaning the answer to the wait call and the reconciliation's late result
- the user's text, after them